A bid that omits information should not win a comparison because of the omission. So a supplier who gives no lead time is not ranked quickest, and an omitted tooling price shows as "not stated" instead of $0. Prices in differing or unstated currencies are left unconverted and unranked against one another. Under the tables appear non-responding suppliers with their days past due, plus each off-format bid and the unsupplied fields named in `fields_missing`. The supplier-quote-request skill in Claude for Manufacturing sets these rules, one of them phrased "Absent is not zero."